Kwame watches the spending for a game studio's tools team. Their model tests have grown to a few thousand items, a sample read turned up some doubtful ones, and he wants all of them examined without a surprise bill.

Tier 3 of the task audit in Anthropic's eval-audit-and-sweep skill (anthropics/cwc-workshops repository) fits sets beyond a few hundred items. It runs one isolated model call per task with a tight audit prompt, collects a structured verdict from each, and aggregates them, automating the approach behind re-annotation efforts such as MMLU-Redux and SWE-bench Verified. The cost is roughly N cheap-model calls, usually small next to the eval's own inference cost, but the budget is the user's, so Claude must ask first: "I can run a per-task auditor over all N tasks, estimated cost ~$X. Want me to?" Afterwards it clusters by flag type and surfaces top issues with example task IDs.